Tracing a claim to the words that back it up matters in, for example, a study aid that answers from a set of lecture notes. A student who reads Claude's answer can be shown, for every claim, the exact passage in the notes that supports it. Claude Platform offers this behavior for answers about your documents through the feature called Citations.